**Registering tools and resources with UI metadata filled in**

The MCP SDK registers tools with `registerTool` and resources with `registerResource`. A server that offers an MCP App, meaning interactive UI inside a Claude conversation, also needs UI metadata on those registrations. The MCP Apps SDK supplies wrappers around the two calls that fill in this metadata: `registerAppTool` for tools and `registerAppResource` for resources. In a JavaScript file such as `server.mjs`, one line placed under the existing SDK imports brings them in:

```js
import { registerAppTool, registerAppResource, RESOURCE_MIME_TYPE } from '@modelcontextprotocol/ext-apps/server';
```